**Claude Desktop 4.23118.0 and 18.19841.0: wider export and import**

Claude Desktop 4.23118.0 is the version at which export and import on third-party (3P) deployments cover more kinds of data. Earlier versions export only sessions, their output files, and project names. If `enabled` (import) or `exportEnabled` (export) under `claudeAiImport` is already on, it applies to the other data, such as memory, scheduled tasks, saved skills, and uploaded plugins, as soon as a user's app updates to 4.23118.0 or later. Designs and slide decks follow at 18.19841.0 or later. To stop import or export, an administrator turns off that setting.